**The `name` in `marketplace.json` (Enterprise Admin Console)**

The `name` field in a plugin marketplace's `marketplace.json` file should be different for each marketplace that you deploy through the Enterprise Admin Console. Claude Desktop installs only one marketplace of each name. This matters when a Claude Desktop 3P user gets marketplaces from several lists, such as per-group permission policies and the organization-wide list, because two marketplaces that share a `name` can't both be installed.